Administrators who want faster enforcement actions against data loss across multiple exfiltration channels can use an integration that analyzes, in detail, the organizational data and activity logs extracted from Claude. This analysis happens in Zscaler Data Security and data loss prevention (DLP) workflows, which connect to Claude through the Claude Compliance API and help strengthen a data protection program. On Claude Enterprise, the Primary Owner enables the API, and the Zscaler setup guide covers the connection.